**I parse our Claude Enterprise audit exports and group rows by entity type. I assumed the Entra tenant events would come through as `sso_connection`, like the SSO activation events do. Am I wrong?**

Yes. In Claude Enterprise audit logs, `org_entra_tenant_linked` (a Microsoft Entra tenant was connected) and `org_entra_tenant_unlinked` (a tenant was disconnected) both have an entity type of n/a. The entity type describes the object an event affects, and these two events aren't tied to one, unlike `org_sso_connection_activated`, which uses `sso_connection`. Match them on the `event` column and read the tenant from `entra_tenant_id` in `event_info`. Both events are listed with a date added of 2026-11-23.